**Q: What does "Change" at the bottom of the portal's Enterprise Frontier Safeguards page do, and is it safe to click through?**

It's for a linked organization that doesn't process protected health information (PHI) but has no access to Enterprise Frontier Safeguards (EFS, in beta). Click **Change** in the Verification Portal and answer the PHI question. If **Change** or the question is missing, ask your Anthropic account team.

Stop first if your company has both a Business Associate Agreement (BAA) and Legacy Zero Data Retention (ZDR). Your current organization might already hold PHI, so keep the no-PHI record off it: don't answer **No** to its PHI question, don't link it from another organization, and don't request the record. Only Anthropic support can remove that record.